A crossword publisher runs a nightly Claude agent that writes puzzle grids to files. The Java job waits for the session to go idle, lists the files in the very next line, and sometimes finds fewer grids than the agent described.

With Claude Managed Agents (beta), this is expected timing. Output files, meaning the files that the agent wrote during the session, can take a few seconds to be listed after the session goes idle. A listing made right away can therefore be incomplete.

```java
var page = client.beta().files().list(FileListParams.builder()
    .scopeId(session.id())
    .addBeta("managed-agents-2026-04-01")
    .build());
for (var entry : page.autoPager()) {
    System.out.println(entry.id() + " " + entry.filename());
}
```

The publisher should not treat the first result from `client.beta().files().list(...)` in the Anthropic Java SDK as final. If a grid is missing, allow a few seconds and run the listing again before marking the night's job as failed.